Dispatchers at an elevator maintenance firm ask an assistant which technician is closest to a stuck lift. The first version described a technician lookup to the Claude API, sent a single request and waited for a name. What came back was a request to perform the lookup.

Claude can't run the firm's code, so the application must drive what is called the agentic loop. Every call to a client-executed tool is a round trip: Claude asks, the application executes, the application reports back, and Claude continues. In API terms, the ask is a `tool_use` block and the report is a `tool_result` block sent in a new request.

This applies to user-defined tools like the technician lookup. It applies equally to Anthropic-schema tools (`memory`, `bash`, `text_editor`, `computer`, `browser`), where Anthropic publishes the schema and the application handles execution.